**Worked example: matching a label by GUID**

Suppose the policy of an AI security server names one Microsoft Purview Information Protection (MIP) label to deny on upload. The server receives file frames from Inference hooks, a Claude Enterprise feature whose file checks are in beta. The first Python attempt never matched, because the configured GUID was uppercase and wrapped in braces. In a frame, `label_id` is a lowercase GUID without braces, so the configured value needs normalizing:

```python
CONFIGURED = "{ABCDEF01-2345-6789-ABCD-EF0123456789}"
BLOCKED = CONFIGURED.strip("{}").lower()


def has_blocked_label(labels_obj):
    if labels_obj["type"] != "found":
        return None  # no labels list; another rule decides
    return any(
        label["type"] == "mip" and label["label_id"] == BLOCKED
        for label in labels_obj["labels"]
    )
```

The argument is the frame's `file.sensitivity_labels` object. The loop visits every entry because `labels` holds 0 to 16 labels in no set order, so `labels[0]` is no guide. An empty list yields `False`, which means only that Anthropic found no label. Anyone who can edit the file can change or remove a label, since it is just text in the file.

The match ignores `entra_tenant_id` on purpose. That field holds the GUID of the tenant that the label names, in the same lowercase form, and it is `null` when the label doesn't name exactly one tenant as a GUID. Requiring a tenant match would let such a label through.

`None` covers the three other types. `not_applicable` is for files that Anthropic doesn't read labels from, such as images or text files, and has no `reason`. `unreadable` means the file can hold a label but something in the file prevented reading one. `not_checked` means the labels weren't read or the read didn't finish. Those last two carry a `reason`, which is `null` when no other fits.